**Comparison: an agreeable chatbot and Juno's approach to tone**

Juno, an AI health assistant for people with chronic illness that runs on Claude, needs candor from its users. The Claude customer case study on Juno explains why: discovering what drives a flare-up requires tracking everything, yet most people won't keep a manual log, and many hold details back from the professionals treating them. Juno stays non-judgmental on purpose, so that people tell it things they might withhold in a live conversation and patterns surface that a clinical intake might miss.

That closeness carries a risk, which the contrast below sets out.

**A model that agrees with everything.** It accepts whatever the user says. The case study warns that such a model can be highly retentive and quietly harmful at the same time. "It creates a cascade that's almost limitless," said Marshall Gould, Juno's co-founder and CEO.

**Juno's prompts.** They draw on motivational theory and guide people toward their own realizations instead of naming what's wrong. They also rely on Gould's Oxford research, which showed that people with chronic illness engage roughly eight times more with encouragement and small wins than with negative content.

The two approaches differ in goal. "Our aim isn't to be the nicest chatbot in the world," Gould said. "It's to create something more actionable, to make people healthier."

Juno's own semantic analysis shows what follows from that choice. User mood often dips over the first few sessions, when Juno isn't simply telling people what they want to hear, and then it climbs over time.